Every few hours, a developer logs in to compare a half-built food truck ordering system against its spec, because the Claude Fable 5 agent building it will run for days and nobody wants surprises at the end. The manual check-ins are eating the week.

Claude Fable 5 can be told to run those checks itself. The recommended instruction for long-running tasks has two placeholders for the interval:

```text
Establish a method for checking your own work at an interval of [X] as you build. Run this every [X interval], verifying your work with subagents against the specification.
```

The developer chooses the interval and fills in both `[X]` and `[X interval]`, for instance with "one completed feature" and "completed feature." The mention of subagents should stay, since separate verifier subagents with fresh context tend to do better than self-critique.